**Does reasoning survive when a non-Claude model answers a turn?**

It does, on conditions. Picture a fallback in which a model outside the Claude family handles one step of a Claude Fable 5.1 conversation. Append its output at the end as an assistant message, limit the content to `text` and `tool_use`, include no `thinking` blocks, and leave every prior message intact. Reasoning from before that step stays valid, as does Fable 5.1 reasoning generated afterward. The Claude API's prefix check, which verifies that the conversation ahead of a thinking block is unchanged, finds no edit in an append of this kind.